**Getting the `MessageBatch` object for one batch**

A developer who holds the ID of a Message Batch and wants the matching `MessageBatch` object from the Claude API sends a `GET` request to `/v1/messages/batches/{message_batch_id}`, with the ID filled in at the end of the path. The object comes back as the response. This operation belongs to the Message Batches API, where its name is Retrieve a Message Batch.